The Anthropic Privacy Center's Consumers collection, for the Claude Free, Pro and Max plans, includes three articles on legal and rights matters. "I think a user is infringing my copyright. How do I report it?" covers copyright reports. "What is Anthropic’s policy for handling governmental requests for user information?" covers government requests. "Privacy rights requests relating to Anthropic’s training data" covers rights requests about training data.